`$message->content[0]->text` is an unsafe way to read a Claude API reply in the Anthropic PHP SDK. The expression takes the first content block and assumes it is a `TextBlock`, and it throws whenever that block has another type. One such case is extended thinking, where a `ThinkingBlock` can come first. The safe form walks through every block and checks its type before using `->text`:

```php
// $message comes from $client->messages->create(...)
foreach ($message->content as $block) {
    if ($block->type === 'text') {
        echo $block->text;
    }
}
```